Chloe, a web developer who listens through NVDA, has Claude Code propose a plan before it works on her code. When she approves the plan, she wants enough quiet time to hear which permission mode she is now in before further output arrives.

The `CLAUDE_AX_ANNOUNCEMENT_HOLD_MS` environment variable controls that pause. It sets how many milliseconds the screen stops updating after a plan is approved in screen reader mode, so that the screen reader can announce the new permission mode. Screen reader mode is Claude Code's opt-in plain, linear text interface, and the variable requires Claude Code v2.1.288 or later.

Chloe chooses 2000 milliseconds to suit her speech rate and sets it in PowerShell:

```powershell
$env:CLAUDE_AX_ANNOUNCEMENT_HOLD_MS = "2000"
claude --ax-screen-reader
```